New hires at Wei's robotics startup keep asking how to run the project, because the setup instructions in the repository are a year old. Wei answers in chat each time and keeps postponing the rewrite.

Writing and refreshing technical documentation is something Claude Code cloud sessions can take on. A cloud session is a Claude Code session that runs on cloud infrastructure and works with code from a GitHub repository. It can generate new documentation or update existing documentation, including README files, API documentation, code comments, and user guides. Wei can select the repository at claude.ai/code, say which file to update, and define what should change and what should stay the same. He is then free to leave the page. When Claude finishes, it pushes the changes to a new branch, and Wei reviews them in a pull request.